**`ui.domain` and the sandbox host**

`ui.domain` is a field that an MCP server sets on an MCP App view's `ui://` resource, under `_meta.ui`. It concerns the sandbox host, the subdomain of `claudemcpcontent.com` that serves the view in Claude. Without `ui.domain`, the sandbox host differs between conversations. Setting the field is the first step in letting Claude frame a website that restricts framing, and the site then lists the sandbox host in its `frame-ancestors` directive along with `https://claude.ai`.